The process-letter skill in Anthropic's Investment Banking plugin (anthropics/financial-services on GitHub) names two checks for a sell-side M&A process letter. Any representations or commitments in the letter should be coordinated with legal. The client should also review and approve the letter before it is sent, because the client may want to adjust its tone or terms.